Who writes the token into Kubernetes? On a Helm install of a Claude Enterprise MCP tunnel, the answer determines how a new connect token gets adopted. When you do it by hand, a brand-new Secret holds the token, and its name goes into `tunnel.connectTokenSecret`. When a secrets tool does it, reuse the existing Secret: have the tool write the new token, verify the Secret's contents, and then trigger a pod restart by applying a different value, whichever you like, for `tunnel.tokenVersion`.